Teddy Ho, Principal Product Manager at AppFolio, described a benefit of the company's Claude-powered messaging that goes beyond time savings. "Not everyone's a great writer," he said in Anthropic's case study. According to Ho, users said the tool helps them navigate challenging situations, especially when they are answering the same question for the twentieth time in a day and need to maintain composure.